AWS Marketplace becomes the billing channel once a customer moves from Amazon Bedrock, billed as a native AWS service, to Claude Platform on AWS. AWS remains the invoicing party, and AWS commitment retirement continues to apply. Negotiated discounts and AWS Marketplace private offers are different: they do not carry over automatically. Commercial terms for Claude Platform on AWS are set up with the Anthropic account representative.